**When Claude Desktop moves a folder-based Cowork project to my account, what exactly travels with it?**

Claude Desktop moves the project's name, description, and instructions to your Claude account, including any Google Drive links. A copy of the project's memory goes along too, but only if memory is on for your account.

Linked projects are handled differently. If the local project is linked to a project in Claude, its description and instructions go into that linked project instead.

The project's folders and files don't move; they stay on your computer. The automatic move happens in Claude Desktop on Pro, Max, and Ultra plans, and on Team and Enterprise plans once Chat and Cowork unified is on for you.